Routine key housekeeping on Claude Platform has a look step and an act step. To look, ask the Admin API for one workspace's active keys, remembering that organization-scoped keys stay out of any workspace-filtered result. To act, send a chosen key's `apikey_...` ID with an inactive status and a new name, which applies both changes at once. The Python SDK offers these steps as `list` and `update` on `client.organization.api_keys`.

```python
client = anthropic.Anthropic()

for api_key in client.organization.api_keys.list(
    limit=10, status="active", workspace_id="wrkspc_01JwQvzr7rXLA5AGx3HKfFUJ"
):
    print(f"{api_key.id}: {api_key.name}")

client.organization.api_keys.update(
    "apikey_01Rj2N8SVvo6BePZj99NhmiT", status="inactive", name="New Key Name"
)
```